# Worked example: a gcloud sign-in rollout for an engineering team

Priya administers laptops for a team of engineers. Her company subscribes to Claude Models on Google Cloud (Anthropic managed), the Anthropic-operated Claude API billed through Google Cloud, and she wants Claude Desktop on 3P (third-party inference) connected to it. The Google Cloud project is already set up, and the devices run Claude Desktop 19.9903.0 or later.

**Workspace ID.** Priya lacks a role that opens the Claude Console. A colleague with `roles/claude.admin` opens the Console from Google Cloud, goes to **Settings > Workspaces**, and sends her the ID.

**Access.** Each engineer is granted `roles/claude.user` on the project. The role covers every workspace in the project, including the ones Priya isn't connecting. A service account that connected would need the same role.

**Authentication.** The candidates are in-app Google sign-in, gcloud sign-in, a credentials file and a helper script. Her engineers have Google accounts and already have the gcloud CLI, which is the case gcloud sign-in suits. She isn't distributing a credentials file, and the company has no tooling of its own for access tokens. Each engineer runs this command, and runs it again when the sign-in expires:

```bash
gcloud auth application-default login
```

**Models.** With gcloud sign-in, Priya lists the models herself. Claude Desktop would find them on its own only with a helper script.

**Configuration.** She pushes the provider settings with MDM (mobile device management). The app itself, a bootstrap server or the Enterprise Admin Console could also have carried them.